**My manager calls the EFS key our "panic button." Fair description?**
*I'm new to this. We serve Claude to our customers from Google Cloud.*

Partly. In Enterprise Frontier Safeguards (EFS, beta) for Claude models on Google Cloud, a platform can choose to create its own encryption key. Disabling that key cuts off access to the records, the encrypted copies of prompts and responses in your Cloud Storage bucket.

Your manager should know two limits. Pressing the button also stops your end customers' requests, so it causes an outage. And its reach ends at the records: Safety Cases and the readable text copies of flagged prompts and responses use the bucket's own encryption, and your key doesn't protect them. The key is optional, and EFS can be set up without one.